**Q: During the first step of oncall-kit setup, does Claude change anything in our monitoring tools?**

It is instructed to keep its probes read-only. In Phase 0 (Discover) of the `oncall-setup` skill in Anthropic's oncall-kit repository, Claude lists every tool or connection available in the session and tests each one lightly: list one dashboard, run one trivial log query, list the last 5 pages or incidents, read the repo's CODEOWNERS. It records what worked, what returned 403 and what doesn't exist. Claude then writes `STACK.md` from `templates/STACK.md`, with one line per capability mapped to a concrete connection, plus the probe result and any gaps, such as no pager being connected.